Crossword solvers using a hint app usually get a nudge from the Claude API quickly, but now and then one request hangs and the player gives up. The developer is considering a trick: if nothing has come back by a set moment, send the same request again.

That trick is a hedged request. The application starts a second attempt at a deadline and keeps whichever of the two finishes first. The work may run twice, so hedging is only for operations that are safe to repeat. Generating a hint qualifies, because a discarded duplicate changes nothing. The same app's agent that spends a player's coins to reveal a word does not qualify, since two attempts could deduct the coins twice.

Each task that reaches the deadline pays for a second attempt, and it pays less if the slower attempt is cancelled.